While sketching the architecture for a gardening advice site, a developer marks every place where text is stored. The nightly job that sends plant care questions to Claude in bulk gets the label "nothing kept," on the guess that requests simply pass through.

That label is wrong for the Message Batches API, the Claude Platform feature that processes large volumes of Messages requests asynchronously. It is not eligible for zero data retention (ZDR). Asynchronous processing requires storage, and data is retained for 29 days. The retention period matches how long the output is on offer: batch results are available for download for 29 days after the batch is created. The accurate label on the diagram is "stored, 29-day retention, not ZDR-eligible."